**Left out on purpose or arrived mid-summary: one name for both**

One developer on `claude-mythos-5-2` sends all but the last two exchanges to be summarized and holds those two back. Another lets the chat continue while the Claude API is still producing a summary, so new exchanges pile up in the meantime. The first is using compaction that keeps recent turns, and the second is using background compaction. In both cases the unsummarized exchanges end up following the compaction block, and the beta feature (header `compact-2026-09-04`) calls them kept turns.